Reducing the load on a help desk is one possible goal for a first AI pilot: an internal chatbot might handle common IT and support questions. Faster software development is another, since a coding agent such as Claude Code could speed up that work and raise code quality in multiple business units. Both ideas appear as example starting projects in Anthropic's Enterprise AI Transformation Guide.